Results from a workflow sandbox without a filesystem still have to reach disk for review. Claude is therefore told to store the return JSON unchanged in `$FRAUD_OUT_DIR/workflow-result.json` using the Write tool, avoiding a Bash heredoc since the data can exceed 50KB. From it come `referrals.adjudicated.json`, `referrals.final.json`, a canonical `referrals.json` identical to final, and two sidecars for the renderers, `source-excerpts.json` and `providers.json`. The mandatory script producing them in Anthropic's `fraud-detection` skill (anthropics/healthcare) is run this way, with `FRAUD_OUT_DIR` re-exported to the run directory first:

```bash
node "${CLAUDE_PLUGIN_ROOT}/skills/fraud-detection/scripts/apply-stages.js"
```